**I assumed my attendees would need special software to fill out a PDF form made by Claude, or would have to print it. Is that right?**

No. An interactive PDF form that Claude creates opens in any PDF reader, and recipients complete it on screen. They click into a field to type, select an option from a dropdown, or check a box.

Their responses save with the PDF when they complete it, so each person can send the filled-in file back to you. For a conference registration form, that means an attendee types a name and email, picks a ticket type from the dropdown, ticks any dietary preferences, and returns the PDF with those answers in it.